**Finding Do it here when the environment sits above the prompt box**

If new sessions in your Claude Desktop Code tab show the environment above the prompt box, you have the earlier layout. There, a fix that Claude proposes comes with one prominent button whose wording tells you where the work will run, for example **Start with worktree** or **Send to cloud**. When that destination isn't the one you want, click the caret next to the button to see alternatives such as **Do it here**. Both controls are on the **Suggested task** card.